Choose thinking titles when two things are true: the app streams Claude Messages API responses and its users sit without text while Claude thinks, and a status line is wanted in place of the reasoning itself. A title is a short line that says what Claude is working on, available in beta with the `thinking-display-titles-2026-12-01` header. Two neighboring options cover other needs. A summary of the thinking shows the reasoning, and progress updates provide only the notes between tool calls.